**An error log line that contains its own solution**

After pointing Claude Opus 4.6, 4.5 or 4.1 code at `claude-opus-5-6`, a developer may find 400 responses from the Messages API in the logs, each reading:

```text
"thinking.type.enabled" is not supported for this model. Use "thinking.type.adaptive" and "output_config.effort" to control thinking behavior.
```

The trigger is a thinking budget, meaning a `thinking` object of type `"enabled"` with a `budget_tokens` count. Claude Opus 5.6 doesn't accept one. The second sentence of the message lists what to send instead: the `"adaptive"` type and an `effort` value inside `output_config`.